**Turning on Amazon Bedrock in Claude Code**

In a manual setup, one environment variable switches Claude Code over to Amazon Bedrock. A region variable is a separate, conditional step: `AWS_REGION`, for example `us-east-1`, matters only when your AWS profile lacks a region or you want a different one than the profile specifies. With a profile that already names the right region, this is the line for Bash or Zsh:

```bash
export CLAUDE_CODE_USE_BEDROCK=1
```

PowerShell users write it this way:

```powershell
$env:CLAUDE_CODE_USE_BEDROCK = "1"
```

In both shells, the switch is `CLAUDE_CODE_USE_BEDROCK` with the value `1`.